An application that reaches Claude through Amazon Bedrock uses model IDs with an `anthropic.` prefix, and that prefix stays in place during an automated model upgrade. Edits tied to features that partner-operated platforms don't offer are left out as well. Both behaviors follow from detecting which cloud platform the code targets, a step performed by `/claude-api migrate`, the migration subcommand of the `claude-api` Agent Skill.